A developer working in a language with no official SDK calls the Claude API over raw HTTP and has to supply three pieces of information on a basic request: the body's format, the credential and the API version. Each travels in its own header. The format goes in `Content-Type: application/json`, the API key goes in `x-api-key`, and the version goes in `anthropic-version: 2026-10-21`.

```bash
curl -s https://api.anthropic.com/v1/messages \
  -H "Content-Type: application/json" \
  -H "x-api-key: $ANTHROPIC_API_KEY" \
  -H "anthropic-version: 2026-10-21" \
  -d '{"model":"claude-opus-5-6","max_tokens":16000,"messages":[{"role":"user","content":"Hello"}]}'
```